The chief of staff at a nonprofit remembers the last tool that simply appeared on everyone's laptop. Nobody knew why it was there or whom to ask, so few people opened it. She wants this launch to be expected.

Claude Cowork, available on paid Claude plans, lets people hand Claude multi-step tasks and return to finished deliverables. Its communications should begin two weeks before launch. Leadership sends a message explaining what Claude Cowork is, why the organization is adopting it and what users can expect. That message should emphasize that Cowork is for delegating real work, not just chat.

Users should also receive the training schedule, pointers to self-service resources and the name of their department champion, the enthusiastic early adopter who helps peers get started. She drafts the executive director's note and attaches a list matching each department to its champion.